# Before and after: revising the instructions of a Claude Fable 5.2 data-import agent

An analyst supervises an agent on Claude Fable 5.2 that imports spreadsheets. It halts often, starts more subagents than the imports need, and begins work without a word. Its system prompt and memory contain these lines:

```text
Feel free to act more independently.
Delegate to subagents whenever you can.
Stop and review at the first error.
Memory: never retry
```

**Line 1** is too vague to reduce approval requests. It becomes a list of routine steps: "Without asking, you may read input files, rerun a failed import, and write to the scratch folder."

**Line 2** is the first place to look for excess delegation. Instructions to delegate in the system prompt, skills, or agent files get reviewed before anyone rewrites the subagent tool's description. The team no longer needs this one and removes it.

**Line 3** is a validation condition that can block autonomous work. It is narrowed to "Stop for review if row counts don't match the input."

**Line 4** is a stale note that Claude Fable 5.2 would keep obeying, so it is deleted.

Since a person is directly in the loop, the team adds this text:

```text
Before you start, say in a line what you're about to do; brief updates while you work help the user follow along. Close with a short recap that stands on its own (what you found, what you did, and what's next), so a reader who only sees the last message has the full picture.
```

On Anthropic's coding tasks, it drew a message ahead of the first tool call in every run, and output tokens per task rose roughly 20 percent.

The harness still asks the analyst to confirm risky or irreversible actions, and the revised prompt applies to new conversations only.